`max` effort has two uses on Claude Fable 5.2: measuring the model's ceiling, and handling the rare task for which time and tokens don't matter. Open-ended problems, such as scientific discovery and mathematics, are the most reasonable place to apply it. Effort governs thinking, tool calls, turn time, and token use, and `max` is costly on the last two counts. Its turns are slow, and they consume many more tokens than turns at `xhigh`.